On a train with only her phone, a mobile app developer wants Claude to fix a typo in a release branch. Her cloud environment has a setup script that installs dependencies, and one flaky install step used to exit with an error and keep the whole session from starting. She had resorted to emptying the script whenever she needed a quick fix.

Claude Code 2.1.314, released October 30, 2026, removed the need for that. It changed cloud sessions started from the web, desktop and mobile apps to start even when a setup script exits with an error, where they previously failed to start.

She can leave the script in place and open the session from the mobile app. A session that starts is therefore no longer proof that setup succeeded, so before asking for a build she has Claude check that the dependencies are installed.